**Assignment mismatch on `stream, err := ...StreamEvents(...)`.** Every Go API I use hands back a value and an error. What's different about Claude Managed Agents streaming?

`client.Beta.Sessions.Events.StreamEvents` returns one value, the SSE (server-sent events) stream, so drop the second variable. It takes a context, the session ID and `anthropic.BetaSessionEventStreamParams{}`. Errors are reported later: call `stream.Err()` once the `stream.Next()` loop has ended.

```go
stream := client.Beta.Sessions.Events.StreamEvents(ctx, session.ID, anthropic.BetaSessionEventStreamParams{})
defer stream.Close()
for stream.Next() {
    fmt.Println(stream.Current().ID)
}
if err := stream.Err(); err != nil {
    panic(err)
}
```

Your habit does hold for the neighboring method in the Anthropic Go SDK. `client.Beta.Sessions.Events.Send` returns an error as its second value, and you check it right at the call, as in `if _, err := ...Send(...); err != nil`.